`IZoomVideoSDKVirtualAudioMic` is the interface that a virtual microphone implements in the Zoom Video SDK. In the Zoom plugin's Video SDK Linux guide, `onMicInitialize` stores the `IZoomVideoSDKAudioSender*` for later use, `onMicStartSend()` and `onMicStopSend()` start and stop the sending of audio frames, and `onMicUninitialized()` resets the stored sender to `nullptr`.

```cpp
class VirtualMic : public IZoomVideoSDKVirtualAudioMic {
public:
    virtual void onMicInitialize(IZoomVideoSDKAudioSender* sender) override {
        audio_sender_ = sender;  // Store for sending
    }

    virtual void onMicStartSend() override {
        // Start sending audio frames
    }

    virtual void onMicStopSend() override { /* Stop sending */ }
    virtual void onMicUninitialized() override { audio_sender_ = nullptr; }

private:
    IZoomVideoSDKAudioSender* audio_sender_ = nullptr;
};
```